Most items in a Claude Opus 5.6 migration tell you to remove, replace or check something, but one invites an experiment. Developers bringing agentic work over from Claude Opus 4.1, 4.5, 4.6, 4.7 or 4.8 are encouraged to try a feature on `claude-opus-5-6` that is still in beta: task budgets.